Headers, body, or both: a secret stored for a Claude Managed Agents (beta) session as an environment variable credential can be confined to particular parts of the agent's outbound requests. One boolean governs request headers and another governs the request body. They are called `header` and `body` (`Header` and `Body` in C# and Go), and they live in an optional object that sits alongside `networking` in the credential's `auth` block. That object is `injection_location`, written `injectionLocation` by Java and PHP developers and `InjectionLocation` by those using C# or Go.